Research Only Mode is the shorter of the two modes in the clinical-trial-protocol-skill, a skill in Anthropic's life-sciences repository. It runs two steps. Step 0, Initialize Intervention, collects information about the device or drug. Step 1, Research Similar Protocols, finds similar trials, FDA guidance and published protocols. The deliverable of this mode is a comprehensive research summary, provided as a formatted .md (markdown) artifact.